**Stuck on a Claude Quickstarts project. Where do I get help?**

The README of Claude Quickstarts, the anthropics/claude-quickstarts repository of starter projects for the Claude API, lists two places under its community and support heading. The first is the Anthropic Discord community at anthropic.com/discord, which the README invites users to join for discussions and support. The second is the Anthropic support documentation at support.anthropic.com, which it recommends for additional help. Each quickstart project also comes with its own README and setup instructions.